**Q: Hi! I was scrolling through our Compliance API feed and found `claude_duet_proactive_usage_credits_enabled`. I've no idea what it refers to, and the old value was null. Does that mean it used to be off?**

The type refers to the setting that lets Claude Duet's scheduled morning briefs and check-ins use usage credits when a member is at a usage limit. When that setting changes, `GET /v1/compliance/activities` returns a `ClaudeOrganizationSettingsUpdated` activity with this type in its `updates` array.

A null `previous_value` should not be read as "off". It means the setting had not been set for the organization, so the organization's default applied until this change. The value after the change is in `current_value`, an optional boolean that can also be null.